**Briefing: What a Remote Session Transcript Contains in the Claude Compliance API**

In the Claude Compliance API, "remote sessions" means Cowork sessions running in cloud environments that Anthropic manages. They are listed with `GET /v1/compliance/apps/sessions/remote`, which spans the organizations the API key may read. One remote session's transcript is retrieved with:

```
GET /v1/compliance/apps/sessions/remote/{claude_remote_session_id}/messages
```

**Included.** The transcript holds the user's prompts, the assistant's responses, and the tool calls along with their results.

**Left out.** Thinking blocks do not appear in it, and neither do images.

**Withheld but marked.** Claude's apps sometimes add notes for the assistant to a user's message without showing those notes to the user. Some of these notes are withheld from the transcript. When that happens, the `text` block still comes back, but it is empty and carries `added_as_context: true`. A reader who meets an empty `text` block with that flag is looking at the place of a withheld app-added note.

**Added and returned in full.** The withholding covers only some notes. Other text that was added to a message is returned in full.

Content in a remote transcript therefore falls into four groups: prompts, responses, tool calls and results that are present; thinking blocks and images that are absent; withheld notes represented by empty flagged blocks; and other added text shown completely.